**Clinical and diagnostic use falls outside Claude Science's purpose**

Diagnosing a patient and making clinical care decisions are not jobs that Claude Science is meant for. A scientist can use these research tools in Claude to propose and refine hypotheses, design experiments, explore gene expression or proteins in interactive viewers, and prepare figures for a paper, all of which count as research. Anthropic describes Claude Science as a research tool that isn't intended for clinical or diagnostic use.